Revoking a customer-managed encryption key (CMEK) does not make every related record unreadable. Anthropic's automated safety scans yield derived records, for example pattern identifiers and match indicators, and these are held under encryption that Anthropic manages. They contain no conversation content and stay readable following key revocation. The name for these records is safety screening metadata.